The Plugins API from Anthropic, which includes the Download Plugin Version Archive endpoint for fetching a plugin version's `.zip` file, is available only to Claude Enterprise organizations. Two groups are explicitly excluded. Claude Platform organizations, also called Claude Console organizations, cannot use it. Organizations that have HIPAA readiness enabled cannot use it either.